**I'm sketching data models for the server our Claude Enterprise org will use with Inference hooks. Can I just reply with whatever format suits us, or is the shape fixed?**

Inference hooks define the shapes, and there are two of them, one per direction. The request schema describes what your AI security server (the endpoint that Inference hooks call for a decision) receives. The verdict schema describes what it sends back, carrying its allow or deny decision. Model both rather than inventing a reply format.

A valid verdict also matters during recovery. After sustained failures trip the circuit breaker, which stops enforcement, Anthropic sends background test requests, provided your Inference hooks settings are unchanged since the trip. The breaker resets on its own only when your server answers one with a valid verdict, allow or deny.